**What goes in the URL when listing tunnel certificates?**

*New to the Claude API. The path for listing certificates has `{tunnel_id}` in curly braces. Do I put the tunnel's name there, or something else?*

Put the tunnel's ID there. `tunnel_id` is the only path parameter of the List Tunnel Certificates endpoint, `GET /v1/tunnels/{tunnel_id}/certificates`. It is a string, and tunnel IDs have the form `tnl_...`. Replace the whole placeholder, braces included, with that ID.

Options such as `include_archived`, `limit` and `page` are query parameters and don't belong in the path. This endpoint is part of the Tunnels API, a research preview that needs the `anthropic-beta: mcp-tunnels-2026-06-22` header and may change without a deprecation period.